**How do I switch off web fetching for Claude Code sessions behind a self-hosted Agent Proxy?**

Add `WebFetch` to `permissions.deny` in the managed settings that reach your sessions. WebFetch is Claude's tool for fetching web content, and that deny entry turns it off.

The sandbox setting `deniedDomains` is no substitute. The sandbox lists apply to sandboxed shell commands, so WebFetch can still reach a host listed only there when the proxy allows it, and the proxy adds the host's credential to WebFetch requests as well.

If your real goal is to keep sessions off one specific host, block that host at the proxy with a request hook, or by ensuring nothing allows it, and keep runners under the runner egress rule.